A shared Slack channel that sometimes includes guests deserves a look before a Terraform apply touches its Claude Tag settings. If the channel or its workspace stores `restrict` and that resource's `settings` omits it, the apply clears it, which can let Claude answer with a guest present. The setting to declare is `guest_policy`. Take its Terraform form from the Terraform Registry, since settings that are objects in the API look different there. The Claude Tag API is a beta for Claude Enterprise organizations only.